**Can I tweak a request when continuing a paused response?**

I resumed a paused response on the beta Claude Messages API, changed a field while I was at it, and trimmed the blocks I appended. Now I get HTTP 400 with `resumption_request_changed`.

**Answer:** Either edit can produce that code. `resumption_request_changed` has two causes. One is that the request differs from the paused request in a field that it must keep. The other is that the blocks you appended are not the complete blocks returned before the pause.

Read the error message, which names the first field that differs. If a field changed, send the same value that the paused request used. If the appended blocks are the problem, send the complete blocks.